**Putting a scene behind the conversation in the Desktop app**

A backdrop behind the conversation shows in the Code tab of the Desktop app; a terminal session of Claude Code draws none. A mod (a plugin with hook code) adds one in two moves: it requests the backdrop, then returns the drawing from a `ui.render` hook for the `Backdrop` render site. The request is `$.theme.set` with a `backdrop` field, and removal is `$.theme.clear()`. Neither call is available before Claude Code v2.1.319.